**Q: Shortcut, the AI spreadsheet tool from Fundamental Research Labs, is just a consumer app, right? I assumed companies weren't really using it.**

It began as a consumer app, but it grew past that. According to Anthropic's case study of Fundamental Research Labs, Shortcut scaled from a consumer app to supporting more than 1,000 companies, with more than 100,000 users. Consumers are still part of that user base, and the case study lists ad agencies, hedge funds, and management consulting firms alongside them. Both numbers are the ones reported at the time of the case study, which covers Shortcut's use of Claude Opus 4.6.